**Q: Starting a fresh repo for Claude resources in Terraform. I always treated the lock file as local clutter, and I install whatever Terraform build is handy. Fine here?**

Change both habits for this project. The Anthropic Terraform provider (`anthropics/anthropic`, in beta) should be used with Terraform 1.11 or later, because write-only secrets need that version. Check the Terraform build on developer machines and in any pipeline, since both run the same configuration.

The lock file, `.terraform.lock.hcl`, should be committed to version control rather than left on one machine. If you begin from a template that ignores it, take it off the ignore list before the first commit.